By default a sandboxed command on Linux is barred from creating user namespaces. Making one requires no capability but hands the creator full capabilities over its own private copy of the mount tree, where bind mounts can be taken away. That matters because a read-only bind guards a path only inside the mount namespace it belongs to, and such binds are how Anthropic Sandbox Runtime (srt) implements every write deny.